**`BesidePrompt`, `Underlay` and their list sites**

`BesidePrompt` is a Claude Code mod render site, an `e.component` value in a `ui.render` hook, for a cell to the right of the prompt; it renders on Desktop and in the Terminal in fullscreen rendering. `Underlay` is a layer visible only where the interface is blank, and it renders only in the Terminal in fullscreen rendering. `BesidePromptList` and `UnderlayList` are the order of those cells and layers, on the same apps as the site each one orders. All four need Claude Code v2.1.331 or later.